**Error handling for `roots/list` in MCP**

`roots/list` is the request through which a Model Context Protocol (MCP) server asks a client for its roots, the filesystem locations the client considers relevant. In protocol version `2026-07-28`, which deprecates the Roots feature, the request arrives inside an `InputRequiredResult`. If an error occurs while the client handles it, the client does not need to replay the initial call with an error message. The reason is that under the `InputRequiredResult` pattern the server is not waiting for a response.